**Q: I'm pretty new to all this and was reading about the "Evals for taste" talk from Code w/ Claude 2026. Did their testing setup just stay a way to check new models, or did it turn into something more?**

It turned into something more. According to the description of "Evals for taste: Hill-climbing a slide-generation agent", the eval system evolved into a development flywheel, a term for a loop of work that keeps feeding itself. What powered that flywheel, the description says, was real user dissatisfaction signals.

An eval system measures how well an AI agent performs. The one in this session was rubric-driven and replayable, was built from real user projects, and reported quality, cost, latency, error and token signals in under 6 hours per model change.